A banking vice president sends precise instructions: a slide called "Overview and Competitive Scope", an embedded chart, 7 named rivals, and the years 2015-2025. She has seen decks come back with reworded headings and trimmed data, and she wants none of that.

The prompt-fidelity standard of the competitive-analysis skill, in Anthropic's anthropics/financial-services repository, treats what a user specifies as "a requirement, not a suggestion". Slide titles and section names keep their exact wording, so her title is not swapped for "FY2024 Competitive Landscape." An "embedded chart" means a real chart object with data labels on the bars or slices, not a formatted table. All 7 competitors and every year appear. Stated values and ratios are used exactly too: in the skill's example, "surpasses DoorDash 4:1, Lyft 8:1" means those ratios, not "7.6x Lyft."